**What values go in `products[]` on Claude's usage and cost endpoints? Any gotchas?**

The Usage and Cost Analytics endpoints accept `messages_api`, `message_batches_api` and `managed_agents_api`. For example:

```
GET /v1/organizations/analytics/usage
  products[]=messages_api
  products[]=message_batches_api
```

The catch is that the filter keeps only rows attributed to the products you name. Traffic attributed to a different product disappears, and so do rows that have no product at all. To see the size of the gap, run the same read without `products[]` and set the two totals side by side. The difference is what the filter dropped.